**How to read the X-Zoom-App-Context header in Node.js**

When Zoom loads a Zoom App's frontend in its embedded browser, the request carries an encrypted HTTP header named `X-Zoom-App-Context`. It contains user and meeting context, so the backend can tell who the user is without OAuth. The Zoom plugin in Anthropic's knowledge-work-plugins repository decrypts it as follows.

First, base64-decode the header and split the bytes. The first 12 are the IV (initialization vector), the last 16 are the auth tag, and the middle is the ciphertext. Next, hash the app's client secret with SHA-256 to get the key. Finally, decrypt with `aes-256-gcm` and parse the result as JSON.

```javascript
const crypto = require('crypto');

function decryptContext(header, clientSecret) {
  const buf = Buffer.from(header, 'base64');
  const iv = buf.slice(0, 12);
  const encryptedData = buf.slice(12, buf.length - 16);
  const tag = buf.slice(buf.length - 16);

  const key = crypto.createHash('sha256')
    .update(clientSecret)
    .digest();

  const decipher = crypto.createDecipheriv('aes-256-gcm', key, iv);
  decipher.setAuthTag(tag);

  const decrypted = Buffer.concat([
    decipher.update(encryptedData),
    decipher.final()
  ]);

  return JSON.parse(decrypted.toString());
}
```

To apply it across requests, the plugin adds Express middleware. It looks up `req.headers['x-zoom-app-context']`, and when the header exists, it calls `decryptContext` with `process.env.ZOOM_APP_CLIENT_SECRET` and saves the object as `req.zoomContext`. It calls `next()` in either case.

Five fields are listed for the decrypted object. The user's Zoom ID is in `uid`, and the app's client ID is in `aud`. The issuer, `iss`, is `marketplace.zoom.us`, and `ts` is a timestamp. A meeting ID appears in `mid` if the user is in a meeting.